`--workspace-id` decides whether a login in `ant`, the Anthropic CLI for the Claude API, asks you to choose a target. Without the flag, `ant auth login --profile <name>` presents an organization/workspace picker in the browser. With the flag and a workspace ID, the named profile (a saved login) is bound directly to that workspace and the picker is skipped.

```sh
ant auth login --profile <name>                               # picker in the browser
ant auth login --profile <name> --workspace-id wrkspc_01...   # no picker
```